**I read "data sharing" on Claude Opus 5.6 as a formality, like ticking a terms box in Google Cloud. Does anything actually get shared?**

Yes, real content does. On Claude Models on Google Cloud (Google managed), turning on data sharing for Claude Opus 5.6 gives Anthropic access to two things: the prompts you send to that model and the responses it returns. The setting is how a project meets the 30-day data retention requirement that applies to Claude Opus 5.6.

Anyone who needs zero data retention should leave data sharing off and get in touch with their Google Cloud or Anthropic account team. A project approved to use the model with zero data retention is exempt from the data sharing requirement.